A founder of a ticketing app has promised to demo seat maps at a trade show in the spring. The work relies on a payments update from another team, and the full feature looks too big to finish in one go. She wants her spec to show all of this.

In Anthropic's product-management plugin, the write-spec skill gives each product requirements document (PRD) a section called Timeline Considerations. According to the skill, it covers three things. The first is hard deadlines, such as contractual commitments, events and compliance dates. The second is dependencies on other teams' work or releases. The third is suggested phasing, if the feature is too large for one release.

Her situation maps onto each part: the trade show is a hard deadline, the payments update is a dependency, and the oversized scope calls for a suggested split into phases.